A drone mapping startup submits a list of forty GitHub repositories for Claude to use and gets a `400`. The developer begins removing entries one by one to find the culprit, though most of them were accepted last week.

A quicker route follows from how the Claude Tag API (beta, available to Claude Enterprise organizations only) treats these failures. Repository errors, which have status `400`, come from a request that contains an added repository entry. An entry is "added" when it isn't in the same list in a current read. A Bundle has two lists, `repositories` for write access and `read_only_repositories`, so an entry present in one counts as added when it's sent in the other. She can read the Bundle's lists now, compare each with what she is sending, and check `error.details.error_code` for the specific cause.